Searching for clues, the maintainer of a birdwatching app's sighting summarizer dumps the full response from every refused sign-in. An expired JWT, a mistyped issuer and a wrong subject all produce identical text, so her plan to branch on the message goes nowhere.

That sameness is deliberate in Workload Identity Federation (WIF), Claude Platform's exchange of an identity provider's JWT (the assertion) for a short-lived token. Whichever check fails, an assertion denial is a `401` `authentication_error` with the fixed message `Authentication failed`. If the errors differed, a caller could use them to probe how a federation rule is configured. To learn the real cause, open the authentication history in the Claude Console at `https://platform.claude.com/keys/workload-identity?tab=history` and find the attempt. Its entry records the deny reason that the response withholds.